**Meeting minutes: code-editing agent, two new 400s after the infrastructure move**

*Background.* The agent streams Claude API responses and has one client tool, `apply_patch`. That tool sets `eager_input_streaming: true`, which streams its input without server-side buffering; the agent validates the input before running it. Traffic now passes through a company gateway set as a custom `base_url`, to Claude Sonnet 5.6. A fallback path uses an older Amazon Bedrock deployment of Sonnet 4.5.

*Item 1: the streaming field.* Availability was reviewed. All models have it on the Claude API, Claude Platform on AWS, Claude Models on Google Cloud (Anthropic managed), Vertex AI, Microsoft Foundry and Amazon Bedrock. Two caveats affect us. Any gateway or proxy may reject the field, and older Bedrock deployments (Opus 4.5 / 4.6, Sonnet 4.0 / 4.5, Haiku 4.5) have responded to it with a 400.

- Decided: omit the field behind the custom `base_url` until someone confirms the upstream is the real API.
- Decided: the Bedrock fallback did return the 400, so the field is removed there.

*Item 2: `tool_choice`.* The agent sent `{"type": "tool", "name": "apply_patch"}`. Claude Sonnet 5.6 takes only `auto` and `none`, like Claude Sonnet 5.5, Claude Opus 5.5 and 5.6, Claude Fable 5.1 and 5.2, and Claude Mythos 5.1 and 5.2; `count_tokens` and Batches enforce this too.

- Decided: use `auto`, name the tool in the prompt, and retry when no call comes back.

*Item 3: patch ordering.* A response may hold several tool calls by default, and patches should apply one at a time.

- Decided: send `{"type": "auto", "disable_parallel_tool_use": true}`. The flag is valid on any `tool_choice` value.